Today a shell script at a parking-meter app company clones the code, feeds files to a model, applies the suggested edits and opens a pull request. The team wants an agent to handle the whole job.

Claude Managed Agents (beta, header `managed-agents-2026-04-01`) covers this with two steps in a fixed order. First comes an agent that declares the GitHub MCP server, which is the connection used for making pull requests. Second comes a session whose `resources` list mounts the repository into the session sandbox. In Python, with an existing environment:

```python
agent = client.beta.agents.create(
    name="Code Reviewer",
    model="claude-opus-5-6",
    mcp_servers=[{"type": "url", "name": "github",
                  "url": "https://api.githubcopilot.com/mcp/"}],
    tools=[{"type": "agent_toolset_20260401"},
           {"type": "mcp_toolset", "mcp_server_name": "github"}],
)

session = client.beta.sessions.create(
    agent=agent.id,
    environment_id=environment.id,
    resources=[{"type": "github_repository",
                "url": "https://github.com/org/repo",
                "authorization_token": "ghp_your_github_token"}],
)
```

The session call takes `agent.id`, so the agent must exist first.